Claude Tag, which brings Claude into Slack, follows a few channels closely and pays less attention to others until someone tags it in. Anthropic's August 13, 2026 announcement compared this to how people navigate Slack. If Claude keeps concluding, message after message, that it has nothing to add in a channel, it goes to sleep there. An @-mention wakes it instantly.